A solo practitioner dislikes tools that start as an empty screen. Before spending an afternoon loading her own files into something new, she wants to see a finished version and judge whether it suits how she works.

The artifact gallery in Claude for Legal is set up in that order. Artifacts are interactive tools, trackers and dashboards among them, for specific legal tasks, and Anthropic says that every one in the gallery opens with an example. The example is there so a user can see how the work comes together before bringing in anything of her own. If she opens Matter board, for instance, she sees its example first. Once she understands it, she adapts the artifact by adding her own data and connectors.